**Reading older WebFetch errors in Claude Code**

A WebFetch result that calls the safety check `temporarily rate-limited` and advises a retry after about a minute comes from a Claude Code version before v2.1.286. On versions before v2.1.285, rate limiting didn't get its own message, and an `Unable to verify` message could mean the check was rate-limited. Both wordings concern the WebFetch domain safety check, in which Claude Code sends a URL's hostname to `api.anthropic.com` before fetching the page.